**Checklist: tidying up background sessions in Claude Code agent view**

Agent view (`claude agents`, research preview) lists Claude Code background sessions in groups. Work through these items when the list has grown long.

- **Confirm that sessions you left are really stopped.** Detaching from an attached session with `←`, `Ctrl+Z`, `/exit`, double `Ctrl+C` or double `Ctrl+D` leaves it running. A `/loop` that was waiting when you left still begins its next iteration on schedule. From inside a session, `/stop` ends it.

- **Pin and label the keepers.** `Ctrl+T` pins a session to the top of its group and keeps its process running while idle. `Ctrl+R` renames a session, and `Shift+↑` or `Shift+↓` changes its position.

- **Collapse groups you only want out of sight.** Press `Enter` on the group header. Collapsing has no effect while a filter is active, because every group then stays expanded.

- **Stop or delete single sessions.** One `Ctrl+X` on a row stops the session. A second `Ctrl+X` within two seconds deletes it from the list, and `Esc` dismisses the confirmation with nothing deleted. A failed stop, for example when the background service isn't responding, doesn't protect the session: the confirmation stays active for another two seconds, and the second press deletes the session and ends its process.

- **Clear a whole group.** `Ctrl+X` on a group header asks for confirmation and then deletes all of the group's sessions, apart from any that Claude Code refuses to delete.

- **Know where deleted conversations go.** The transcript stays on your local machine, and `claude --resume` gives you access to it.